Craft breweries pay for their own questions in a fermentation-tracking app. The team adds a button that has Claude run calculations on batch readings, and that button alone fails with a 400, while ordinary questions still go through.

The app relies on linked billing, the Claude Platform OAuth beta that charges Claude API requests to a customer's Claude organization. Billable code execution features can't be charged that way. A request that bills a customer and uses them gets `400 invalid_request_error` with no error code.

Route the calculation requests differently: authenticate as your operator service account, which is the service account that operates your OAuth app, and bill them to your own organization. Those costs are then yours. That route is closed to an organization that Anthropic has limited to billing customers, because it can't pay for requests itself.